**I'm new to Claude Code. After adding my company's gateway key, I get a warning at launch that ends with "auth may not work as expected". What did I do?**

You have two credential sources set at once, and the warning names both of them. A credential source is a place Claude Code gets its token or key from. Older versions of Claude Code word the same problem differently, with the names of the sources where `SOURCE` stands:

```text
Auth conflict: Both a token (SOURCE) and an API key (SOURCE) are set
```

To fix it, decide which of the two credentials you want Claude Code to use, then follow the step that the warning lists for that credential.